**Q: What can I actually do with a service account's workspaces through the Claude API?**

There are three operations, all documented in the beta API reference under the organization's service account Workspaces endpoints: Add Workspace To Service Account, List Workspaces For Service Account, and Remove Workspace From Service Account. They map to these routes:

```
POST   /v1/organizations/service_accounts/{service_account_id}/workspaces
GET    /v1/organizations/service_accounts/{service_account_id}/workspaces
DELETE /v1/organizations/service_accounts/{service_account_id}/workspaces/{workspace_id}
```

Adding and listing share one path and differ only in the HTTP method, while removal appends the ID of the workspace to drop. Each of the three requires an OAuth access token with the `org:admin` scope, and none of them accepts an Admin API key.